Some of the workshops that buy Rafael's remote-assistance app still run 32-bit Windows. He plans to reuse his 64-bit packaging script, which deletes one Zoom subfolder and copies Microsoft's support libraries to a single place.

The script needs changing. For an x86 (32-bit) deployment of a Zoom Meeting SDK Windows app, the Microsoft Visual C++ runtime DLLs must be copied to both the `bin` directory and the `bin/aomhost` directory. This instruction comes from the deployment guide in the partner-built Zoom plugin of Anthropic's knowledge-work-plugins repository.

The other two architectures work the opposite way: x64 and ARM64 deployments remove `bin/aomhost` before the runtime DLLs are copied. Rafael's x86 script therefore drops the deletion step and performs the copy twice, once for `bin` and once for `bin/aomhost`.